A developer at an accounting automation product finds a new client on Anthropic's list of qualifying companies and flags the account as ready. Nothing has been approved on Anthropic's side, though.

Appearing on the eligibility list doesn't grant approval for Enterprise Frontier Safeguards (EFS) on Claude Platform. The product's team still has to:

1. Create a single user profile, the record that represents this client.
2. Mark the profile as eligible, in the Claude Console or through the API.
3. Save the user profile ID with the client's record in their own database.

Anthropic then decides on approval. One case differs: if the client in turn serves Claude to its own customers, the team uses two user profiles for it in place of one.